One Model Context Protocol SDK might expose optional extensions through a plugin system while another provides extension points, and both approaches are acceptable. So is any other mechanism that the SDK's maintainers prefer. The reason is that the structure and packaging of extensions inside SDKs were left unspecified by SEP-2133, the MCP proposal on extensions that was created 2025-01-21 and holds Final status.